Smart reports in Claude Enterprise, which show a team's work in Claude and its cost, can be run by people who are not admins. Owners can let team leads without admin status run reports for their own groups. The purpose, as Anthropic explained in October 2026, is that the people closest to the work act on the findings.